**`Agent(name=...)` when migrating to the Claude Agent SDK**

The `name` field of the OpenAI Agents SDK's `Agent(...)`, as in `Agent(name="Expense Approver", ...)`, is not needed in `ClaudeAgentOptions`, the Claude Agent SDK's Python object that carries model, tools and system prompt. Options are a config value, not a named entity, so the field has nothing to label. Names for subagents go on `AgentDefinition`.